Nine of the ten starting models in Anthropic's Claude Opus 5.6 migration checklist share an item about saving tool results, and Claude Sonnet 5.6 is the exception. If your agent runs on any Opus model from Claude Opus 4.1 to Claude Opus 5.5, or on Claude Sonnet 5 or 5.5, verify during the move that it saves the results of its tools. The check matters only when the agent uses context editing.